The `platform-efs-attestation-2026-11-05` beta, combined with `policy_attestations`, lets a platform create an end customer's user profile and mark it as eligible in one create request. In the SDK and the CLI, the platform calls the beta create method and passes the beta. The field name depends on the SDK language: `policyAttestations` in Java and PHP, `PolicyAttestations` in C# and Go. The beta and the field are identical whether the mark is for Enterprise Frontier Safeguards (EFS) or zero data retention (ZDR).

```
beta:  platform-efs-attestation-2026-11-05
field: policy_attestations
```